`import httpx` and `from httpx` mark the modules to inspect when upgrading the `anthropic` Python SDK from 0.x to 1.x. Release 1.x moved its HTTP layer from `httpx` to `httpx2`, the maintained, API-compatible fork. A module with one of these imports may need changes if it hands `httpx` objects to the SDK. A module that uses `httpx` only to call some other service is unrelated to the upgrade and stays as it is.

```bash
rg -n -F -e "import httpx" -e "from httpx" src/
```